The SDK's auto-paginating iterator requests further pages of a Claude Tag API list on its own, as does the `ant` CLI, so `limit` doesn't cap the total number of results. With cURL, or with the CLI's `--format raw`, you request each page yourself. This Python SDK example for the beta API (Claude Enterprise organizations only) walks through a workspace's channels, passing Slack's own workspace ID:

```python
client = anthropic.Anthropic()

channels = client.beta.organization.claude_tag.slack_channels.list(
    slack_workspace_id="T01ABCD2EFG"
)

for channel in channels:
    print(f"{channel.id}: {channel.slack.channel_id}")
```